**Adding a running conversation to agent view**

A conversation you started in a regular `claude` session can join the rows you dispatched from Claude Code's agent view (research preview), and it continues running after the move. There are two ways to do it. To background it and land in agent view at once, press `←` with the prompt empty, which works immediately even before any message has been sent. The other way needs at least one message in the session and asks for one if it is fresh. That is the `/bg` command.